Cursor is an AI coding agent for building professional software. It supports every major frontier model alongside Cursor's own. Anthropic's July 2026 customer story about the company, which covers Cursor's evaluation of Claude Fable 5, says this broad model support makes Cursor "an unusually neutral judge" of how each model actually performs.